**Should I write my own retry loop for Fable 5.2 declines?**

*I'm about to code a wrapper that spots a policy refusal from `claude-fable-5-2` and resends the prompt to Opus. Is there something built in?*

Yes: server-side refusal fallbacks, a beta feature. When Claude Fable 5.2 declines on policy grounds, the Claude API re-runs the same request on your chosen fallback model inside the same call. Including it by default on `claude-fable-5-2` requests is recommended. Send the header `anthropic-beta: server-side-fallback-2026-07-01` and a body such as:

```json
{
  "model": "claude-fable-5-2",
  "max_tokens": 16000,
  "fallbacks": [{"model": "claude-opus-4-8"}],
  "messages": [{"role": "user", "content": "Draft a short product blurb"}]
}
```

Leave `fallbacks` out on the Batches API, which rejects it, and on Amazon Bedrock, Vertex AI and Microsoft Foundry, where it is unavailable. The fallback model can also refuse.